Testing a Claude Managed Agents deployment right away takes a POST request, and a curl command without a body defaults to GET. The launch-your-agent skill therefore spells out the method with `-X POST` and sends `{}` as the body. In the command below, `$BASE` holds `https://api.anthropic.com/v1` and `H` holds the request headers:

```bash
curl -X POST -d '{}' "$BASE/deployments/$DEPLOYMENT_ID/run?beta=true" "${H[@]}"
```

When curl falls back to GET, the skill says the manual run fails with a 405.